**Teaching Claude your repository's house rules**

Where files belong, which labels go on pull requests, what dependencies need installing: conventions like these reach Claude Tag in Slack when you write them into a file named `CLAUDE.md` and place it at the root of the GitHub repository. Keep hard requirements separate, though. Because that file is guidance rather than a gate, a mandatory label or a required check belongs in a repository rule.